Dispatchers at a freight company get loading plans from a tool that calls the Claude API. Now and then a plan puts more weight on a truck than seems possible. The developer keeps rewording the prompt without knowing where the reasoning went astray.

Chain-of-thought verification gives a view into that reasoning. The method is to use Claude's thinking feature with this setting:

```text
display: "summarized"
```

When an answer looks wrong, the developer reviews the summarized reasoning in the `thinking` blocks. That review can reveal faulty logic or assumptions, such as a plan built on the wrong truck capacity.

This is one of the advanced techniques against hallucinations, which are outputs that are factually incorrect or inconsistent with the given context. Like the other techniques, it reduces them without eliminating them, so critical information such as a weight limit should always be validated.